The built-in browser is Claude's own browser in Claude Cowork, one of the browser options that Team and Enterprise organizations can turn on or off. It opens in the Claude side panel inside the Cowork desktop app. Users don't have to install anything to get it. It has one operating requirement: the desktop app must be both open and online for Claude to work in this browser.